**When the project outgrows its original plan**

Four months after receiving free API credits from Anthropic, program administrator Oluwaseun Bello watches his climate research group take on two partner labs and a much larger dataset. The team has begun rationing its Claude calls through a shared calendar.

Anthropic's AI for Science Program has a route for this. If a research program's needs change significantly over time, it should submit an updated application to discuss potential adjustments to its credit allocation. The updated application opens that discussion; it does not guarantee a change.

Oluwaseun can describe the expanded team and the new scope of work in that application. Bringing in the partner researchers is something he can handle himself: because the credits sit under a single organization ID, he can add or remove collaborators as needed, distribute credits among them, and monitor usage across the team.